Suppose a denied event in AWS CloudTrail lists your key's ARN in `resources.ARN` and carries `Y21lay12YWxpZGF0aW9u` in `requestParameters.encryptionContext.associatedData`. One more match is needed before treating it as an expected error from Anthropic's check of a customer-managed encryption key (CMEK) on Claude Platform or Claude Enterprise: the account behind the call. It must read `915198916910`, and the field to look at is `userIdentity.accountId`. Only the three values together identify these errors.